Tomás, a product manager, wrote in his plan that the agent should finish the whole backend before touching any interface code. A colleague asks whether that matches how the agent actually works.

It does not. According to `prompts/BUILD_PLAN_TEMPLATE.md` in anthropics/riv2025-long-horizon-coding-agent-demo, an archived repository built for the AWS re:Invent 2025 demo, the coding agent builds in phases:

```
Phase 1: Shared types + Frontend scaffold (React + Vite + Tailwind)
Phase 2a: CDK infrastructure + stub Lambda handlers → commit & push
Phase 2b: Wait for CI/CD deployment, then implement full handlers
Phase 3: Wire VITE_API_URL into frontend, connect to live API
Phase 4: Polish UI, write tests, final commit
```

The template tells authors, "Your implementation notes should align with this phased approach." Tomás therefore rewrites his `<key_implementation_notes>` so that shared types and the frontend scaffold come first, the backend follows in two steps, and connection to the live API, polish and tests come last.